**Q: I only ever use an MCP SDK and never read the auth spec. Does the Authorization Interest Group's work reach me at all?**

It is meant to. The SDKs for the Model Context Protocol (MCP) ship the auth client implementations, and for that reason the MCP Authorization Interest Group counts the SDK Maintainers among its related groups. The group's findings should inform auth ergonomics and defaults across the SDKs rather than in a single language. If you want to add your own experience with an SDK's auth client, the `#auth-ig` channel on the MCP Contributors Discord is open to anyone.